When a user says to close an NCR (nonconformance report) tracked by the claude-for-manufacturing plugin, the Quality Register row has to record two things: the moment of that instruction and the person who gave it. The moment goes into `closed_at`, a timestamp with zone, and the person goes into `closed_by`, a string kept as the user gave it. Either field may be null until `status` becomes `closed`, at which point both become required. The skill responsible for filling them in is `ncr-writeup`, under the plugin's quality register record contract in anthropics/claude-plugins-official.